**Q: I've run internal apt repos for years and want to host the Claude Desktop offline package for Linux in one. What's the process per release, and can I mark the repo `trusted=yes` to save effort?**

Don't use `trusted=yes`. With that option, `apt` accepts your repository even without a valid signature. For each new version of the offline package:

1. Download the new `.deb` and check its signature.
2. Rename the file with `dpkg-name`, which comes in the `dpkg-dev` package, and add it to your repository.
3. Sign the repository with your own key, and name that key with `signed-by` in the apt source on each device.

Give the offline package its own repository. If a device with the standard Claude Desktop package can reach it, `apt` replaces the standard package with the same or a newer offline version.